Anthropic's pricing example for fallback credit, a Claude Platform beta, follows one refused request. It reads 100,000 tokens from Claude Opus 5.5's cache, is refused, and is retried on Claude Opus 4.8, where the prompt has the same token count. Without a credit token, those tokens are billed as 5-minute cache writes at $6.25 per million, or $0.625. With the token, they are billed as cache reads at $0.50 per million, or $0.05. Prices are in USD, and the cache read price differs for other models.